# How to adjust Claude Code in VS Code after version 2.1.361

Claude Code 2.1.361 (January 6, 2027) brought four additions to VS Code. Three are settings for the interface called the new look, and one extends the agent map.

**Review edits without a diff tab.** Find the Open Diff Before Edit setting and turn it off. You then review Claude's edits in the permission request, the prompt where you approve an action, instead of in a diff tab. This setting is for the new look.

**See commands and thinking without opening each one.** Use `claudeCode.expandByDefault`. In the new look, it makes commands and thinking start out expanded.

**Select text without a popup.** In the new look, selecting text brings up a popup offering Quote and Side question. The `claudeCode.showSelectionActions` setting lets you turn that popup off.

**Stop a loop or a scheduled prompt.** Open the agent map:

```
/tasks
```

The release added waiting loops and scheduled prompts to this map and gave each one a button that stops it.

| Goal | Control |
|---|---|
| Review edits in the permission request | Open Diff Before Edit, turned off |
| Start commands and thinking expanded | `claudeCode.expandByDefault` |
| Remove the Quote and Side question popup | `claudeCode.showSelectionActions` |
| Stop a waiting loop or scheduled prompt | Its stop button in `/tasks` |